**Fast mode compared with effort level in Claude Code**

Fast mode and effort level are two Claude Code settings that both influence response speed, by different means. Fast mode lowers latency and raises cost while model quality stays the same. A lower effort level shortens thinking time, which speeds up responses but can reduce quality on complex tasks. The settings are not exclusive: on straightforward tasks, fast mode together with a lower effort level yields maximum speed.